Account endpoints and user endpoints for Zoom Phone call records differ by one scope, according to the granular OAuth scopes reference in the partner-built Zoom plugin for Claude. Fetching or syncing a user's records, through Get user's call history, Get user's call logs, Sync user's call history or Sync user's call logs, comes with three listed scopes. The account-wide Get account's call history and Get account's call logs come with two, `phone:read:list_call_logs:admin` and `phone:read:list_call_logs:master`. The additional scope on the user endpoints is the form without a suffix, `phone:read:list_call_logs`.